Seeing an advisor thread go idle or terminate in a Claude Managed Agents (beta) session does not tell a client that the advice has landed, because the delivery may come after those events. Watching for `agent.tool_use` or `agent.thread_message_sent` does not help either, as a consultation produces neither. The event that carries the advisor's guidance to the primary thread is `agent.thread_message_received`.